**Q: I'm new to this. If I ask Claude about something that happened recently, can I trust what it tells me?**

It depends on whether the event falls after the model's knowledge cutoff, which is the last point in time covered by its training data. When your question concerns events more recent than that date, the Claude model may not have accurate information. As an example, Claude Sonnet 4.6 was trained on data up until August 2025, so an answer from Claude Sonnet 4.6 about something from late 2025 or 2026 may be inaccurate. Compare the date of the event with the cutoff of the model you are using, and verify the answer elsewhere if the event is the later of the two.